Claude 3.5 Haiku with latency optimization and distilled Claude 3 Haiku were the two options Anthropic set side by side in its December 3, 2024 announcement. The first, a faster version powered by AWS Trainium2 chips, was positioned for general use cases. The second, Claude 3 Haiku trained on knowledge transferred from Claude 3.5 Sonnet, was positioned for high-volume, repetitive use cases. Both were available in preview in Amazon Bedrock, and Anthropic directed developers to the Amazon Bedrock console to get started.